**Which `tool_choice` values survive the upgrade to Claude Fable 5.2? Even our token counting call started failing.**

Two of the four survive. Claude Fable 5 accepts `auto`, `none`, `any`, and `tool`. On `claude-fable-5-2`, forced tool choice is rejected: `{type: "any"}` and `{type: "tool", name: "..."}` both return a 400 `invalid_request_error`. The token counting endpoint returns the same error, which explains your failing count request if it carries a forced value.

That leaves `auto` and `none`. For a turn that must not call any tools, this setting still works on Claude Fable 5.2:

```json
"tool_choice": {"type": "none"}
```

To get a tool call, use `auto` and name the tool in your instruction.